**Why follow-up questions work in the TypeScript MCP chatbot**

Claude can answer a follow-up question in the TypeScript Model Context Protocol (MCP) client tutorial because the client retains the conversation in a field:

```typescript
private messages: Anthropic.MessageParam[] = [];
```

Next to it are the tool list, typed `Anthropic.Tool[]`, and the two parts of the server connection: `mcp`, an MCP `Client`, and `transport`, a `StdioClientTransport` that starts as `null`. The class that gathers all of this state is named `MCPClient`.